**What the Law Student Plugin produces**

The Law Student Plugin in Anthropic's claude-for-legal repository produces study scaffolds. According to its README, "Every output is a study scaffold, not a model answer." The plugin structures the student's thinking, drills the student with Socratic questions, and flags what the student got wrong. It does not write the outline, the brief or the essay, because the README says doing so "would defeat the purpose." Citations that appear in its study materials are tagged for verification.